A finance-tools developer at a software company wants to charge Claude Code usage back to each team. His workaround is to download session transcripts, count characters, and estimate tokens. He also hoped to see Claude's reasoning and response times there.

Compliance API session transcripts are the wrong place for these numbers. Whether local (sessions on users' machines) or remote (sessions in the cloud), they include no token usage, cost, or latency, and they contain no thinking blocks. Character counts are a weak stand-in too, since tool inputs and result text are truncated to 10,000 bytes each by default.

For Claude Enterprise, token usage and cost are available through the Claude Enterprise Analytics API, so the chargeback report should draw from it. Transcripts remain the way to read prompts, responses, and tool calls.